What counts as a Server Card for a Model Context Protocol (MCP) server? Which standardized document format does such a card have to use? How does a client locate the card for one particular server? Answering these three questions is the concrete assignment written into the charter of the MCP Server Card Working Group.